Holding the encryption key yourself, or turning off Anthropic Human Review, is possible on Claude Platform while data stays on Anthropic-managed storage, the default. No customer-owned bucket is part of that arrangement, so the workspace isn't on Enterprise Frontier Safeguards (EFS), the beta Zero Data Retention offering, and Anthropic still stores encrypted copies of its prompts and responses. The two choices, a customer-managed key and Anthropic Human Review off, are provided by Enterprise Data Controls, which an organization gets by accepting the EFS and Enterprise Data Controls terms.